**Okay, I'm on Ubuntu and want to try Claude Desktop. How do I actually get it onto my machine?**

Installation of the Claude Desktop Linux beta, announced on June 30, 2026, takes two steps. First, add Anthropic's apt repository to your system. Second, install the package with apt:

```
sudo apt install claude-desktop
```

The order matters, since Anthropic's instructions have you add the repository before running the command. The package name is `claude-desktop`. The same procedure applies on Debian, the other supported distribution, and the app runs on both x64 and arm64.